**Q: Could someone show me complete working code for shipping a TypeScript Agent SDK app as one Bun-compiled file for Apple Silicon Macs?**

This is the pattern for an executable built with `bun build --compile` for macOS on Apple Silicon:

```typescript
import binPath from "@anthropic-ai/claude-agent-sdk-darwin-arm64/claude" with { type: "file" };
import { extractFromBunfs } from "@anthropic-ai/claude-agent-sdk/extract";
import { query } from "@anthropic-ai/claude-agent-sdk";

const cliPath = extractFromBunfs(binPath);

for await (const message of query({
  prompt: "Hello",
  options: { pathToClaudeCodeExecutable: cliPath },
})) {
  console.log(message);
}
```

The first import embeds the native Claude Code binary as a file asset. `extractFromBunfs()` copies it to a real path, and `pathToClaudeCodeExecutable` tells the TypeScript Agent SDK to use that path. Without these steps the compiled app throws `Native CLI binary for <platform>-<arch> not found`. For another platform, change the platform package in the first import to match your `--target`.